Tool spans normally associated with the API have a different origin once a Managed Agents deployment uses a self-hosted sandbox. The API no longer runs those tools, so tracing them moves to the SDK side. The component that does it is the environment worker, and this holds for the worker in the Go, TypeScript, and Python Anthropic SDKs. It traces with OpenTelemetry every tool that it executes. The worker's process needs SDK tracing configured, and traffic from the sandbox to your collector or observability platform must be allowed.